**Questions and answers about taking AI Fluency for Scientists**

*What is it?*
AI Fluency for Scientists is a beta course on Claude Academy. It offers a structured program that shows scientists how to go about their work in an AI-fluent way.

*I run experiments at the bench and have never used an AI tool. Is that a problem?*
It is not, because no AI experience is needed. The intended audience is working life scientists, whether their work is at the bench, computational or clinical.

*How long does it take?*
The full course runs about 3 hours across 40 lessons. A single lesson lasts between 2 and 7 minutes.

*Is it mostly reading?*
Most of the lessons are hands-on, and you do the exercises in Claude.

*Will I receive a badge when I finish?*
This course has no completion badge.

*What topics does it cover, and in what order?*
Six sections make up the course:

1. Lay the groundwork
2. Give AI the context and goals it needs
3. Build good habits for working with AI
4. Learn to work agentically
5. Find the edge of Claude's evolving capabilities
6. Set benchmarks for the progress that matters to you

*Where would I learn about iterating on Claude's answers?*
That topic belongs to "Build good habits for working with AI", which includes lesson 15, "Treat the first output as a draft". By the end of that third section you have seven habits that apply to any AI tool.